Some rules for Claude Cowork matter to just one body of work, like a formatting convention that should not spread to unrelated tasks. The place for such a rule is the page of the relevant Claude Project, under Instructions. What a user writes there is called Project instructions. Their scope ends at that Project, and they layer over the broader Instructions for Claude, which continue to apply to every task the user runs.